An application that calls several Claude models, say Claude Opus 5.6 for some requests and Claude Haiku 5.5 for others, has a lifecycle status and a retirement commitment to track for each. Claude Platform gathers both items in one place, and the coverage extends to every Claude model, so one page serves for a whole model lineup. That page is called "Model deprecations" and is found at https://platform.claude.com/docs/en/about-claude/model-deprecations.